A glossary for new engineers at a company that makes a sheet-music search tool has a blank entry: how long do Anthropic's encrypted copies of requests sit in the company's cloud bucket, and what is that time called?

The term in Enterprise Frontier Safeguards (EFS, in beta) is "retention period." It means the limited number of days that Sealed Safety Data stays in the customer's bucket after the request is sent. Sealed Safety Data is the prompts, responses, and model reasoning that Anthropic writes to customer-owned storage, encrypted in its own format. On Claude Platform and on Claude Models on Google Cloud (Anthropic managed), the retention period is up to 28 days. The entry should keep the words "up to." It can add that with Amazon S3 on Claude Platform, old versions and some objects stay longer.